A preview comes first, the user's approval comes second, and only then does a publish or a change run. That sequence is what the Claude marketplace listing promises for the Hermoso SEO & AI Search plugin, and the listing applies it to every publish and every change the plugin makes. A blog post that the plugin has written, for example, is published only once the user approves it.